**Questions and answers about AI Fluency for Scientists (beta)**

*What kind of course is it?*
AI Fluency for Scientists is a beta course on Claude Academy. It is a structured program for approaching scientific work in an AI-fluent way.

*I have never used an AI tool. Can I still take it?*
Yes. No AI experience is needed.

*Does it suit a clinical researcher, or only computational people?*
Clinical, bench and computational scientists are all part of the intended audience, which is working scientists in the life sciences.

*How long does it take?*
About 3 hours, spread over 40 lessons. Each lesson takes between 2 and 7 minutes; lesson 38, "Run it twice," takes 3.

*Is it mostly reading?*
No. Most lessons are hands-on exercises that learners try in Claude.

*Will I earn a badge when I finish?*
No completion badge is offered for this course.

*What does it cover, and in what order?*
There are six sections:

1. Lay the groundwork
2. Give AI the context and goals it needs
3. Build good habits for working with AI
4. Learn to work agentically
5. Find the edge of Claude's evolving capabilities
6. Set benchmarks for the progress that matters to you

*Which section helps me compare models on my own tasks?*
The sixth. It leaves learners with their own benchmark for testing a newly released model on their work.